Facing a long list of government opportunities, the founder of a six-person IT support firm doubts she can compete for most of them. She wants to know which single detail about her company does the most to narrow the list.

The grant-rfp-writer skill in Anthropic's Small Business plugin names certifications as "the highest-leverage field" in the organization profile, the record of a business that it builds once and reads at every later step. Its reasoning has two parts. Certifications cut the eligible universe down to something a small organization can actually compete in, and set-aside solicitations are where the realistic wins live.

The practical step is to record every set-aside certification her firm holds in the profile's classification part. The ones the skill lists are 8(a), HUBZone, WOSB or EDWOSB, SDVOSB, minority-owned, and state and local equivalents.